**The "GDPR Compliance" example category**

"GDPR Compliance" is the compliance-focused example of a custom category in the Claude Code Security Reviewer Action's documentation. Custom categories are organization-specific additions to the action's security audit. This example checks for personal data processing without consent mechanisms, missing data retention limits, and lack of data portability APIs.

```
**GDPR Compliance:**
- Personal data processing without consent mechanisms
- Missing data retention limits
- Lack of data portability APIs
```